Notice the moments when you tell Claude Code something you have already told it several times, such as your team's coding standards or how PR feedback should be structured. That repetition is the signal to look for. An explanation given again and again is ready to be captured once in a reusable markdown file that Claude applies automatically, which is a skill.